Every night, a job at a fitness-coaching app copies the reviewers' findings into the company's storage bucket, waits fifteen minutes, and fails if Anthropic's investigation request still shows as open. It fails on every run.

The wait is too short. In Enterprise Frontier Safeguards, which is in beta, such a request is a Safety Case, and the team's answer is a response file written to the Case bucket at `review-responses/<case_id>.json`. In a Google Cloud Storage bucket set up with the Terraform file from the Claude Console, that path starts with the organization ID. Anthropic checks `review-responses/` on a schedule, so the team should allow a day before expecting the Safety Case to close.

The fix is to split the job. One step writes the file. A second step, a day later, reads `status.type` in the Safety Case file under `review-cases/` and raises an alert only if it is still `open`.